**The `retry-after` header when listing Claude Academy enrollments**

`retry-after` gives the number of seconds to wait after the Admin API's `GET /v1/organizations/academy/enrollments` answers with a 429, which means your organization sent too many requests. Wait that long, then try the request again, and send one request at a time. The endpoint has a rate limit of its own that applies in addition to the Admin API's rate limit.